Anyone who runs the anthropics/healthcare fraud-detection skill fetches the NCCI, PFS and MCD datasets under their own license, and the tool reads those files without redistributing the CPT content in them. Each of these datasets bears a standard license notice, visible in the header of any fetched NCCI file. The notice belongs to the American Medical Association, which holds the copyright in CPT codes and descriptions. The skill's REFERENCE-DATA.md states that a valid AMA CPT license is required and that payers processing claims typically have one.